**Q: How do I tell from Claude for M365 traces which Office app, platform and model a request used?**

Look at `agent.query`, the root span that the add-in sends to your custom OpenTelemetry collector once per user turn. Five of its attributes describe the environment:

- `agent.surface` names the Office surface: `sheet`, `doc`, `slide`, or `mail`.
- `agent.vendor` is `m`, for Microsoft.
- `agent.selected_model` is the model selected for the session.
- `office.platform` is `PC`, `Mac`, `OfficeOnline`, `iOS`, `Android`, or `Universal`.
- `office.version` is the Office build number.

For example, filtering on `agent.surface` equal to `slide` and `office.platform` equal to `Mac` narrows the view to slide turns on Macs.